Marta runs a microbiology lab and has been picking up AI tips from hallway conversations and scattered videos. She wants something organized that she can finish in roughly an afternoon, and she wonders whether it would also give her a credential for her annual review.

AI Fluency for Scientists (beta), a course on Claude Academy, meets her first need. It is a structured program that teaches scientists how to approach their work in an AI-fluent way. The course has 40 lessons and takes about 3 hours, so Marta can plan her time around that figure. It does not meet her second need, because the course offers no completion badge. She should take it for the skills, knowing that it is labeled beta.